**Welcome note for a new platform engineer: who controls our Claude rate limits**

Before you touch any limit, here is how the pieces fit. Our Claude Console organization has rate limits, and each workspace inside it may carry overrides: its own values for a rate limit group, such as the Claude Opus 5.5 model group. When a workspace has no override for a group, the organization's value governs it.

You will meet that inheritance on your first day. List a workspace's limits with the Rate Limits API (part of the Admin API) and you may get back only one or two groups. Nothing is broken. The default response contains overrides only, so every group you don't see is inheriting from the organization. Add `include_inherited=true`, or read the organization endpoint, to get those numbers.

You have two ways to edit a workspace. For a quick manual change, open the Rate limits page in the Claude Console, choose the workspace under the **Workspace** dropdown menu, and press **Edit** on the model's row. From code, call the Set Workspace Rate Limits endpoint, which sets or clears overrides on one group per request. Setting workspace limits isn't available on Claude Platform on AWS.

Teams will ask you for more capacity than the organization has. The API can't grant it. It has no write operation for organization limits, which go up only through a separate request for higher limits. An oversized override doesn't get around this either: if `org_limit` in the response reads 4000 requests per minute and you store 5000, the API keeps your 5000 and enforces 4000, the smaller number.

Finally, set expectations about timing. A change needs up to about an hour, and the workspace runs under its previous values until then.